After editing a few files, a QA engineer wants to replay the same sample conversation without retyping each message into the browser. The anthropics/commerce-agents repository includes a script for this, and it covers the entertainment demo, ACME Tickets:

```bash
scripts/smoke_chat.py --vertical entertainment
scripts/smoke_chat.py --vertical entertainment --merchant
```

The first form runs the three sample storefront turns listed in the entertainment README: asking for seated tier options at The Headliner's Friday show, asking for the face value and fees in the lower bowl price, and holding two lower bowl tickets. Adding `--merchant` runs the portal's sample turns, which begin with the Friday show's pacing. In that sequence the third turn applies nothing until the change is approved on its card, and the last two turns follow the approval.